**`max_tokens` covers thinking and text together (Claude API)**

`max_tokens` is one limit shared by Claude's thinking and its answer text. When the two together reach it, the response ends like this:

```json
"stop_reason": "max_tokens"
```

A value chosen to fit only the answer is often too small once Claude thinks about a hard request. The fix depends on whether the reasoning was needed. If it was, raise `max_tokens`. If it was not, lower effort.